**Q: How is Claude meant to refer to the different student sheets when it wraps up a differentiated lesson?**

By their group names. When the closing chat message in Anthropic's k12-lesson-differentiation skill mentions the tier sheets, Claude is instructed to use each sheet's group name and to note once which level the name stands for. The skill's own example is "Group A = below grade level". The tier sheets are the three student documents that the skill produces for below, at and above grade-level proficiency. This naming rule belongs to the close, the final part of the chat message that delivers the documents to the teacher.